**My plugin skill needs a helper shell script and a few pages of background notes. Where do people usually put those alongside the skill definition?**

The example-skill template in Anthropic's claude-plugins-official repository shows four optional additions that sit next to SKILL.md in a Claude Code skill's directory: a README.md for additional documentation, `references/` for reference materials, `examples/` for example files and `scripts/` for helper scripts.

```
skills/
└── skill-name/
    ├── SKILL.md          # Main skill definition
    ├── README.md         # Additional documentation
    ├── references/       # Reference materials
    │   └── patterns.md
    ├── examples/         # Example files
    │   └── sample.md
    └── scripts/          # Helper scripts
        └── helper.sh
```

Following that layout, your shell script belongs in `scripts/` and your background notes fit in `references/`.